`stop_details` is the field of a Claude API response that identifies a refusal. When it exists and its `type` is `"refusal"`, the request was refused. With the fallback credit beta (`fallback-credit-2026-07-01`), which bills a retry on another model at cache read prices, the credit token is found in `stop_details.fallback_credit_token`. The token may be absent, so Python SDK code tests it before building retries that depend on it.

```python
details = response.stop_details
if details and details.type == "refusal":
    token = details.fallback_credit_token
    attempts = []
    if token:
        attempts.append((messages, token))
```

`response` is the reply to the original `messages`.